Shelf availability at a public library lives in a system that only the library's own server code can query, yet the agent building reading lists for forty branches needs those answers as it works. In Claude Managed Agents (beta), that is a custom tool: the agent emits `agent.custom_tool_use`, and the client does the work. While following dynamic workflow runs, the client checks the permission, runs the function, and replies. In Python:

```python
case "agent.custom_tool_use" if event.evaluated_permission == "allow":
    result = call_tool(event.name, event.input)  # your function; returns text
    client.beta.sessions.events.send(
        session.id,
        events=[{
            "type": "user.custom_tool_result",
            "custom_tool_use_id": event.id,
            "content": [{"type": "text", "text": result}],
        }],
    )
```

When `evaluated_permission` is anything but `"allow"`, this branch neither runs the tool nor answers. The server can refuse a late answer with a 400, so catch `anthropic.BadRequestError` around the `send`, log it and continue.